Ruby is the SDK language in which an otherwise optional tool can turn into a requirement for Claude in Microsoft Foundry. A Ruby client authenticating with Microsoft Entra ID receives a token provider, and Anthropic's documented provider does not produce tokens by itself. It draws them from a command-line tool that issues Entra ID tokens through `az account get-access-token`. That tool is the Azure CLI, and it must be present wherever this provider is used.